Federation rules and Anthropic service accounts are paired one to one in the recommended Workload Identity Federation setup for Idira Secure Workload Access (SWA). The rule matches a workload's SPIFFE ID (its SWA-assigned identity), and the service account is what that workload acts as on the Claude API. When another SWA workload arrives and needs different access, create two resources for it: a new rule and a new service account.